# Decision guide: prompt, add a skill or create one

Claude Skills let Claude apply a packaged approach to a task automatically. They are on the Free, Pro, Max, Ultra, Team and Enterprise plans and require Code execution and file creation to be on. Use these questions to choose a route.

**Is this the first time, or the only time, you need the task done?**
Write a good prompt. For any work that matters, tell Claude the format you want, the tone that fits and an example of a good result. That habit pays off whether or not a skill ever comes of it.

**Are you new to Skills and want a starting point?**
Open Customize > Skills and add a pre-built skill from Discover.

**Have you already explained this task to Claude more than once?**
The task is a good candidate for a skill of your own. The signal is specific: you catch yourself giving the same format, tone and example for the same task a second time. At that point, package them.

**Are you worried that you aren't technical enough?**
You don't have to be technical. Identify a task that suits a skill and describe it to Claude in conversation. Claude handles the building and structuring and produces a properly formatted skill file.

**Would you rather author it yourself?**
Writing your own custom skill is also an option.

A marketer who writes a single announcement can simply prompt. One who has twice laid out the same categories for sorting customer feedback has found a skill worth creating.